An agent that takes advice from another model yet does all the work itself needs two explicit switches in Claude Managed Agents (beta). Without them, a new agent with an advisor can also delegate to inline agents and start workflow runs, because both capabilities default to enabled under the `multiagent_20261001` type (unavailable on Amazon Bedrock). The switches are `subagents` and `workflows`, each disabled:

```json
{
  "multiagent": {
    "type": "multiagent_20261001",
    "advisor": { "type": "enabled", "model": "claude-opus-5-6" },
    "subagents": { "type": "disabled" },
    "workflows": { "type": "disabled" }
  }
}
```